A hotel group's operations dashboard logs failures from the job that adds Claude to each property's Slack channel. Three different messages show up with status `409`, and the developer has begun writing a separate handler for each.

One handler is enough. In the Claude Tag API (beta, for Claude Enterprise organizations only), the code `slack_channel_set_up_settings_conflict` carries any one of these messages, where "place" means a channel or workspace:

```text
the settings changed while this request ran; read them again and retry
```

```text
the place was removed while this request ran; read it again and retry
```

```text
the channel changed while this request ran
```

All three mean that another change overlapped the setup request. Match on `error.details.error_code`, don't rely on the returned channel ID, and resend the setup request if the channel still needs it.